"Tool use with Claude" is the fourth module of the Claude Academy course "Claude with Google Cloud's Vertex AI". Following an introduction and a project overview, it covers tool functions, tool schemas, handling message blocks and sending tool results. It continues with multi-turn conversations with tools, implementing multiple turns and using multiple tools. The last lessons are The batch tool, Tools for structured data, The text edit tool and The web search tool, and a quiz ends the module.